Audio from a custom microphone can be pushed from a background thread that must be started and shut down cleanly. The Zoom plugin's `VirtualMic` class for the Windows Video SDK controls such a `std::thread` with a `std::atomic<bool>` flag. Sending begins in `onMicStartSend`, which opens any configured PCM file as binary, raises the flag and spawns the thread. Shutdown happens in `onMicStopSend`, which lowers the flag, joins, and closes the file. The destructor repeats the flag and join steps:

```cpp
VirtualMic::~VirtualMic() {
    m_sending = false;
    if (m_sendThread.joinable()) {
        m_sendThread.join();
    }
}
```